**Finding changes to an MCP server's configuration in the compliance feed**

When someone edits how an MCP server is configured, Anthropic's Compliance API logs the edit as an entry that names the server twice, by ID in `mcp_server_id` and by name in `mcp_server_name`, alongside the `actor` behind the change. Such an entry may also include `id`, `created_at`, `organization_id`, `organization_uuid` and `attestations`, which is an array of objects. Listing activities with `GET /v1/compliance/activities` returns this entry as a McpServerUpdated object, whose `type` is `mcp_server_updated`.